# Design note: showing cost and cache state in a Claude Code status line

This note covers what a Claude Code status line script can display about spend and prompt caching, and what each value means.

**Cache data.** Scripts read cache statistics from the `prompt_cache` object. Its numbers are the same ones shown on the `Prompt cache (main)` line of `/usage`. That line requires Claude Code v2.1.251 or later, appears after the main conversation's first API response, and reports the request count, the share of input tokens served from cache, cache misses, and whether the cache is currently warm.

**Portability.** The counts are taken from the cache token fields in the API's responses, which is why the `/usage` line works on every provider and gateway. There is one empty case to remember: while no response has reported cache tokens, the line ends with `no prompt caching reported by the API` where the warm or cold status would be.

**Meaning of warm and cold.** Warm means the cached prefix is still within its cache lifetime, and `/usage` states the TTL (time to live) in effect. For a cold cache, it shows how long the session has sat idle.

**Scope.** The statistics describe the main conversation and leave out subagents, so any label should say so. `/clear` resets the line together with the Session block.

**Cost field.** The status line's cost field holds the same total as the session cost in `/usage`. That total includes the data residency adjustment: a Claude API response billed at the 1.1× rate has its tokens' list price multiplied by 1.1. The multiplied figure is also what counts toward `--max-budget-usd`.